**Can I send a teammate a link that opens Claude Code on their phone with the task already typed in?**

Yes. Take the base URL `https://claude.ai/code/new` and add query parameters to it. When your teammate taps the link, the Claude mobile app for iOS or Android opens its new Claude Code session page with your values filled in.

Five parameters are available:

- `q` (or its alias `prompt`) fills the prompt box
- `repo` picks a GitHub repository
- `branch` picks a branch of that repository
- `mode` sets the permission mode
- `model` chooses the model for the session

Some have conditions. `branch` needs `repo`, and `model` needs iOS app version 1.261109 or Android version 1.261118 or later. Without the app installed, the link opens in a browser, which ignores `branch`, `mode`, and `model`.